**Which knobs can I turn on a tunnel deployment?**

*We're putting an MCP tunnel for Claude Enterprise on Kubernetes, and my lead wants a list of what's adjustable. What does its configuration actually consist of?*

It includes two kinds of things: proxy settings and chart values. The proxy is the component that connects to your MCP servers. The chart is what a Helm install uses, and Helm is the setup path for Kubernetes, while Docker Compose is the path for a Linux host.

Both kinds are documented in the [Configuration](https://platform.claude.com/docs/en/agents-and-tools/mcp-tunnels/claude-enterprise/configuration) reference for Claude Enterprise MCP tunnels, so build your list from there. Forward proxy settings belong to a different reference, the network requirements, along with hostnames and ports.